**Replacing a kitchen-timer hack in a grant-writing tool**

To avoid losing long drafts, a nonprofit's developer splits every grant proposal into small chapters by hand. His app calls Claude Sonnet 5.5 on Claude Models on Google Cloud (Anthropic managed), where a request can end after 30 minutes and leave no resumption token, the value needed to continue a stopped turn.

Resumable Messages (beta) offers a shorter server timeout, the time the API spends on one request. With the `resumption-2026-10-08` beta header sent, he adds a top-level field:

```json
"server_timeout_minutes": 25
```

The field accepts integers from 15 to 60, but on this platform the value should be 15 to 29 so the turn pauses first. The response is then a 200 with `stop_reason: "server_timeout"`, sometimes earlier than the value. If it carries a token, he resumes as he would after a `max_tokens` stop. Some stops get no token.